**Two complaints about my Claude agent: sometimes its reasoning is shallow, other times it does far too much overall. Which setting addresses which?**

Shallow reasoning is an effort question. The effort parameter controls how deeply Claude reasons about each step. Too much overall work is a task budget question, because `task_budget` governs the total work across the agentic loop. Effort tunes depth and the task budget tunes breadth, so they complement each other and sit together in `output_config`, shown here in Python:

```python
output_config = {
    "effort": "high",
    "task_budget": {"type": "tokens", "total": 64000},
}
```

Task budgets are advisory and in beta on the Messages API. They require the `task-budgets-2026-03-13` header and a supported model, such as Claude Opus 5.6.